Three people at a sports analytics firm disagree about where to fix an expired certificate on the stack that connects Claude to their match data. One wants to run the renewal on every machine.

For a Claude Enterprise MCP tunnel, the answer depends on who issues the server certificate and where the install runs:

- **The setup component issues it:** Run the setup component's renewal steps in the cluster or on the first Docker Compose host. If the last setup run failed, run setup again before renewing.
- **The firm issues it:** Skip those steps and renew the server certificate directly.
- **An added Docker Compose host copies it from the first host:** Don't renew on the added host. Renew on the first host if its certificate also needs renewal, then copy the new certificate over.

On a research preview tunnel, these instructions require release 3.0.0 or later.